# Decision guide: where should a Claude Agent SDK subagent come from?

Subagents are separate agent instances that the main agent spawns through the Agent tool. An application can obtain them in three ways.

| Option | How it works |
| :- | :- |
| In code | `AgentDefinition` entries in the `agents` option of `query()`, which is the recommended route for SDK applications |
| In files | Markdown files in `.claude/agents/` directories |
| Built in | The `general-purpose` subagent, which needs no definition |

**You want a specialist defined by your application.** Write an `AgentDefinition`. The minimum is two strings: a `description` that explains in natural language when to use the agent, and a `prompt` that serves as its system prompt. All remaining fields can be left out.

**You prefer definitions kept as files.** Use `.claude/agents/`. Watch for name collisions, because an agent defined programmatically takes precedence over a filesystem-based agent of the same name.

**You need no specialist.** Define nothing. When Claude calls the Agent tool with no `subagent_type`, it gets `general-purpose`, even in an application with no agents of its own.

**You don't want that default.** Set `CLAUDE_AGENT_SDK_DISABLE_BUILTIN_AGENTS=1`. An Agent tool call without a `subagent_type` then fails with `subagent_type is required`.

**One definition serves two roles.** An agent can run as the main thread agent or be invoked as a subagent, and `initialPrompt` behaves differently in each case. On the main thread it is auto-submitted as the first user turn. In a subagent invocation it is ignored, so anything the agent needs in both roles should not live only in `initialPrompt`.